Ben edits short ads for a tea company. Wanting consistency, he describes the creator's room in every request: the wall color, the plant, the daylight. Oddly, the room keeps shifting a little each time.

The QuickDesign skill, from the quickdesign plugin in anthropics/claude-plugins-community, calls its answer the setting-lock principle. When a video segment takes place in the same setting as the avatar, meaning the supplied photo of the person, the prompt should not re-list scene tokens, the words that describe the surroundings. According to the skill's avatar reference, `nano-banana-2` reads "cream walls, plant in corner, framed art on the wall, soft natural daylight" as a fresh scene description and re-paints those elements even when the photo already shows them. Drift accumulates.

Ben's fix is to delete the room description, describe only what is new, and say that the room and lighting stay unchanged from `@Image1`, the avatar photo.